An engineer's log-analysis agent is configured to have the Claude API drop old tool output, yet a 60,000-token conversation shows nothing removed. He suspects a bug.

The default threshold explains it. Tool result clearing (`clear_tool_uses_20250919`) is a strategy of context editing, a beta feature that removes content from the history before Claude receives it and uses the `context-management-2025-06-27` header. Its `trigger` option decides when the strategy activates: clearing starts once the prompt exceeds the threshold. When `trigger` is omitted, that threshold is 100,000 input tokens, which his conversation has not reached.

To start earlier, he sets a lower value in the edit that goes in `context_management.edits`, shown here in Python:

```python
edit = {
    "type": "clear_tool_uses_20250919",
    "trigger": {"type": "input_tokens", "value": 30000},
}
```

The threshold can be expressed in either `input_tokens` or `tool_uses`, so he could instead tie activation to the number of tool uses.